Structured data has to be parsed out of a tool's reply, because a tool function hands Claude's script a plain string. For a database tool named `query_database`, the Python that Claude runs in the code execution container might read:

```python
rows = json.loads(await query_database({"sql": "<sql>"}))
```

The `await` sits at the top level of the script. This await-then-parse pattern belongs to programmatic tool calling on the Claude API, which requires `code_execution_20260120` or later.